# Design note: organizing Claude Tag bundles by capability

**Context.** Claude Tag needs different access in different Slack channels. The unit for grouping that access is the bundle: connectors, repositories, domain entries, plugins, and instructions gathered under one name, which Claude takes on wherever the bundle applies. A bundle serves two purposes, giving several channels the same access and limiting a new connector to some channels from the start. Adding one requires the **Owner** role or the **Claude Tag Admin** permission.

**Granularity.** Several small bundles can be composed per channel. With `data-readonly`, `github-write`, and `monitoring` kept separate, `#platform-eng` can receive all three, `#gtm-analytics` can receive `data-readonly` alone, and `#incidents` can receive `monitoring` with `github-write`. Maintenance stays local too. Because each credential is defined once, rotating a Datadog key is an edit to one bundle, and the others aren't touched.

**Naming.** An admin choosing bundles for a channel reads their names, so a name should describe the grant. `gtm-tools` and `github-write` keep their meaning when several teams share the bundle. A team name such as `devprod-team` is the better fit only when the thing being reused is one team's full access.

**Placement of guidance.** Instructions can live in a bundle or at a place, depending on what they are attached to.

| The guidance is tied to | Put it in |
| :- | :- |
| The bundle's connectors, wherever they go | The bundle's **Instructions** section |
| A particular workspace or channel | Workspace or channel instructions |

Under this split, a description of the warehouse tables goes in `data-readonly` and reaches both `#platform-eng` and `#gtm-analytics`. A preference about report layout in `#gtm-analytics` stays in that channel's instructions.